**Empty, overlong or symbol-laden upload names**

An empty name, a 300-character name and a name like `a|b*.csv` all fail on the Claude API's Files API. The first two fall outside the allowed length of 1–255 characters. The third uses `|` and `*`, which are forbidden along with `/`, `\`, `?`, `"`, `:`, `<`, `>` and the Unicode characters numbered 0 through 31. In every such case the status is 400 and the error is "Invalid file name".